A vineyard's nightly job asks Claude for harvest summaries. One night the call stalls, and the timeout error appears about half an hour later, although the developer had read that requests give up after 10 minutes.

The defaults of the Anthropic TypeScript SDK explain the gap. The 10-minute `timeout` applies to each attempt separately, and `maxRetries` defaults to 2, which allows three attempts in all. An attempt that times out is retried. `APIConnectionTimeoutError` is thrown only when the last attempt times out too, so three stalled attempts use 30 minutes plus the waits between them.

Lowering either number shortens the worst case. This client makes at most two attempts of one minute each:

```typescript
const client = new Anthropic({
  maxRetries: 1,
  timeout: 60 * 1000 // milliseconds, per attempt
});
```

Setting `timeout` also turns off the SDK's check for long requests.